A film-script coverage service shares its identity provider with a build pipeline and several cron jobs. The lead engineer wants only the production back end to be able to act as the company's app when it talks to Anthropic's authorization server.

The app's client authentication settings in Claude Platform OAuth (beta; details may change) control this. `auth.claude.com` accepts any JWT from the identity provider as the app's client assertion, the signed proof of the app's identity, provided that it matches the app's subject pattern and claim conditions. Loose settings would admit the other workloads' tokens too, so she narrows them. The `sub` claim carries the back end's subject, for example `workload:prod:claude-integration-backend`. When the app has a subject pattern, an assertion's `sub` must match it.